# The Claude Code Managed Settings Configuration in the Claude API

A Claude Enterprise organization's Claude Code managed settings have a configuration with two adjustable parts: the mode, and the order of the RBAC Groups (role-based access control groups) that have settings. The Update Claude Code Managed Settings Configuration endpoint, `POST /v1/organizations/claude_code/managed_settings/configuration`, changes either part or both in one atomic write.

The mode is sent as an object in the optional `mode` body parameter, and it has two forms: `{"type": "organization"}` and `{"type": "rbac_groups"}`.

Access has three conditions. The Claude Code Managed Settings API is in beta and is open to Claude Enterprise organizations only. Each request needs the header `anthropic-beta: ce-claude-code-managed-settings-2026-10-06`, and a request that omits it, or that comes from an organization not enabled for the beta, gets a `404`. The credential is an organization-level Admin API key that holds the `write:claude_code_managed_settings` scope.

This request sets the mode to `organization`:

```bash
curl https://api.anthropic.com/v1/organizations/claude_code/managed_settings/configuration \
    -H 'Content-Type: application/json' \
    -H 'anthropic-version: 2026-10-21' \
    -H 'anthropic-beta: ce-claude-code-managed-settings-2026-10-06' \
    -H "Authorization: Bearer $ANTHROPIC_API_KEY" \
    -d '{"mode": {"type": "organization"}}'
```

A successful call returns a `BetaClaudeCodeManagedSettingsConfiguration` object, which looks like this:

```json
{
  "mode": {
    "type": "organization"
  },
  "mode_updated_at": "2019-12-27T18:11:19.117Z",
  "rbac_group_order": [
    "rbac_group_012rppKaSVsmTo6NqRDXQXNF"
  ],
  "rbac_group_order_version": "rbac_group_order_version",
  "type": "claude_code_managed_settings_configuration"
}
```

The `type` value identifies the object, `mode` and `mode_updated_at` concern the mode, and `rbac_group_order` with `rbac_group_order_version` concern the group order.